The prompt in a structured outputs request on Claude Platform is not stored, and neither is the answer that Claude writes. The JSON schema that shapes the answer is treated differently: it is the only item cached, and it stays for up to 24 hours counted from its last use. Covered Models are subject to restrictions as well. These conditions together describe the feature's eligibility for Zero Data Retention (ZDR), which is rated qualified.